Support tickets for an astronomy club's observing-guide writer show one error from two kinds of jobs: some were picked up long after they stalled, and others were picked up promptly. Both get a 400 whose `error.details.error_code` is `resumption_token_unusable`.

The jobs run `claude-haiku-5-5` with Resumable Messages, a beta feature of the Claude API (header `resumption-2026-10-08`) in which a token continues an unfinished turn. This code covers three causes: the token has expired, the request falls outside the token's scope, or the API can't use the token.

Only the scope case is fixed by resending, and the request has to come from inside the scope. For the other causes, continue without that token: resend an earlier resuming request whose token hasn't expired, start the turn again, or prepare the turn and ask Claude to continue in a `user` message.